**Quick one: what's the right check for "is this attestation active" in the Compliance API's Security posture JSON?**

Accept two values of the attestation's `state`: `in_force` and `null`. They mean the same thing, that the attestation is in effect, and `null` turns up only on manual controls. The states `review_due`, `setting_changed` and `check_passing` all mean it is not in effect, and any state you don't recognize should be read that way too. An allowlist in Python covers this:

```python
def in_effect(control):
    att = control["attestation"]
    return att is not None and att["state"] in ("in_force", None)
```

Keep a `null` `state` distinct from a `null` `attestation`. The function sees only attestations the response shows, and some kinds are left out.